To save typing, Kwame wants one broad pattern that lets his analytics key reach any Amazon cloud service. He is writing an entry in the secrets file of Claude Code's self-hosted Agent Proxy, where `allowed_hosts` lists the hosts that the proxy may send that entry's secret to.

A wildcard spanning all of AWS also matches endpoints that other AWS customers run, such as their API Gateway or S3 website hosts. Exact names can be shared as well: on `storage.googleapis.com`, anyone can own a bucket. This matters because anyone who can edit the organization's saved credentials can have the secret sent to every listed host.

Each entry should get the narrowest list it needs, such as a single host:

```yaml
example-api-token:
  material: file:/etc/agent-proxy/secrets/example-api-token
  allowed_hosts: [api.example.com]
```